An invoice-processing service on Claude Opus 4.8 gets its structured results by making the model call one extraction tool on every request. The developer wants a lower per-token price and is looking at Claude Opus 5.6.

Claude Opus 5.6 costs less per token than Claude Opus 5, Claude Opus 4.8 and Claude Opus 4.7. Messages API code coming from any of the three meets these changes, among others:

- Thinking is always on and can't be disabled. Omit `thinking` or set its type to `"adaptive"`, and lower the effort level for less thinking.
- A tool call can't be forced. Use the `tool_choice` type `auto` (the default) or `none`.
- The default effort is lower.

For the invoice service, the forced call is replaced by asking for the extraction tool in the prompt.